**How to Add Terminal49 to Claude and Find a Tool by Task**

To use Terminal49 with Claude, open its page in the Claude marketplace on claude.com and select "Add to Claude," which opens in a new tab. Terminal49 is a plugin for tracking ocean shipments and containers.

Its listing says the plugin helps with four tasks. The listing names its tools without describing each one, so the pairings below rest on the tool names themselves.

**Finding and monitoring shipments and containers.** On the container side, the matching names are `search_container`, `list_containers`, `get_container`, `summarize_containers` and `track_container`. On the shipment side, they are `list_shipments` and `get_shipment_details`.

**Inspecting routes and transport events.** Two container tools carry these words directly: `get_container_route` and `get_container_transport_events`.

**Checking supported shipping lines.** The tool named for this task is `get_supported_shipping_lines`.

**Creating new tracking requests.** The listing states that the plugin can create tracking requests. The names that refer to tracking are `track_container` and `list_tracking_requests`.

Two further tools, `list_parties` and `search_docs`, sit outside those four headings by name but are part of the same plugin.

Counted by subject, seven of the tools concern containers: `get_container`, `get_container_route`, `get_container_transport_events`, `list_containers`, `search_container`, `track_container` and `summarize_containers`. The other six are `get_shipment_details`, `list_shipments`, `list_tracking_requests`, `get_supported_shipping_lines`, `list_parties` and `search_docs`.